**Install-wide client settings in the MCP Inspector**

Marek configured how the MCP Inspector identifies itself by filling in a dialog in the browser weeks ago. Today he needs one terminal run to use a different, pre-registered OAuth client, and he has been hand-editing files and reverting them afterwards.

What he entered in the web client's **Client Settings** dialog was written to `~/.mcp-inspector/storage/client.json`. That file holds the install-level client settings: the client metadata URL, the enterprise identity provider (IdP), and the web callback path.

No editing is needed for a one-off run, because three command-line flags override `client.json`:

- `--client-id` and `--client-secret` identify a pre-registered static client.
- `--client-metadata-url` points to a Client ID Metadata Document.

Marek passes `--client-id` and `--client-secret` on the command line, and those values take precedence over what `client.json` contains.